If a marketplace owner changes the release number in a Claude Code marketplace entry while the plugin's own `plugin.json` manifest still carries a different one, the manifest's number prevails. The field involved is `version`, and its precedence is fixed: setting the entry's `strict` field to `true` or `false` does not reverse it. This is easy to get backwards, because two other kinds of metadata favor the marketplace side. For `defaultEnabled` and for display fields like `displayName`, the entry overrides the manifest.